**Q: I'd like to build a Claude agent that makes and publishes short videos for social media. What would a sensible set of tools look like?**

Claude Academy's course on Claude with Google Cloud's Vertex AI sketches this kind of agent and suggests four tools:

- `bash` provides access to FFMPEG, which stitches images and sound into video.
- `generate_image` creates images from text prompts.
- `text_to_speech` converts text to audio.
- `post_media` publishes content to social media.

The set follows the practice of giving an agent reasonably abstract tools that Claude can combine, rather than tools that solve one specific problem. With these four, the example agent can handle "Create and post a video on Python programming" automatically, or generate an image for the user's approval before making the video.